A continuous integration helper has a `run_tests` tool that takes 4 minutes. Its developer wants Claude to acknowledge the run immediately and needs to know how many API calls the exchange takes.

With async tools on the Claude Messages API, where a slow call is answered early and completed later, this conversation needs three requests. The `wait` tool is declared in `tools` alongside `run_tests`.

1. The application sends the user's task, and Claude calls `run_tests`.
2. Right away, the application adds a result for `run_tests` with `status: "running"`. Claude says that the tests are running and then calls `wait`.
3. When the tests finish 4 minutes later, the application adds a result for `wait` and a second result for `run_tests` that has the outcome. Claude reports which test failed.

Request 2 can also end with Claude calling other tools or ending its turn.